# What a tunnel check tells you: MCP tunnels in Claude Enterprise

When a tool call through an MCP tunnel in Claude Enterprise fails, the cause can be the connection, the certificate, or your own MCP server. A few commands, run on each install of the tunnel stack, tell these apart. They read the logs of two components: the tunnel client (`tunnel-client`), which connects to Anthropic, and the proxy (`mcp-proxy`), which routes requests to your MCP server.

The first piece of evidence is the phrase `relay authenticated` in the tunnel client's log. It records that Anthropic accepted the install's connect token. On a healthy install, those lines name your routes, and the log holds no `at capacity` line.

That evidence has limits. A `relay authenticated` line does not establish that the connection is still up, and it does not establish that the domain and certificate are correct. Once a server has a connector, a real tool call is the test to run.

If a request has failed, examine three points in this order:

1. The tunnel client's connection to Anthropic.
2. The TLS handshake between Anthropic and the proxy.
3. The proxy's routing to your MCP server.

Sometimes neither log mentions the request. In that case, move on to the organization, certificate, and route checks.

One version condition governs all of this. A research preview tunnel in claude.ai is one whose page shows a **Beta** badge or **Beta token**, or lacks a **Connect tokens** section. For such a tunnel, these checks apply only on release 3.0.0 or later. On an earlier release, follow the procedure for upgrading from research preview or contact your Anthropic account team.